A Claude Code `mcp_tool` hook, which calls a tool on an MCP server, gives no verdict when the tool's answer is too large to read. The hook error then says that the tool "gave no answer that could be read, because a message from the server was too large" or that it "answered without its text". The consequence depends on the event. On `PreToolUse`, Claude Code refuses the tool call that the hook was checking. The error is non-blocking on other events, such as `UserPromptSubmit`, `PostToolUse`, and `Stop`.